**A tool that reads from the outside world without changing anything**

Searching the web modifies nothing in the tool's environment, yet it does reach external entities. In the Python Agent SDK those two properties map to `readOnlyHint=True` and `openWorldHint=True`, set together on a `ToolAnnotations` object and handed to `@tool`. Both names come from the `claude_agent_sdk` package. The annotations describe behavior and are not a security control for clients.

```python
from claude_agent_sdk import tool, ToolAnnotations


@tool("search", "Search the web", {"query": str},
      annotations=ToolAnnotations(readOnlyHint=True, openWorldHint=True))
async def search(args):
    return {"content": [{"type": "text", "text": f"Results for: {args['query']}"}]}
```